# Worked example: tracking `model` settings through two agent updates

This example follows one Claude Managed Agents agent (beta) through the Python SDK and records what happens to effort, speed and the inference geo pin.

**Create.** The object form of `model` carries both an effort level and a US pin:

```python
agent = client.beta.agents.create(
    name="Geo-pinned assistant",
    model={"id": "claude-opus-5-6", "effort": "high", "inference_geo": "us"},
    system="You are a helpful assistant.",
)
print(agent.model.inference_geo)
```

The printed value is the `us` pin. For `effort`, any of `low`, `medium`, `high`, `xhigh` or `max` is an accepted string, and an object such as `{"type": "high"}` is accepted as well.

**Update 1: same model ID, nothing else.**

```python
step1 = client.beta.agents.update(
    agent.id,
    version=agent.version,
    model={"id": "claude-opus-5-6"},
)
```

The new object replaces the stored one entirely, so the missing `inference_geo` removes the pin. Effort behaves differently: with the `id` unchanged, the stored `high` is retained. It is the only model field treated this way.

**Update 2: a new model with fast mode.**

```python
step2 = client.beta.agents.update(
    agent.id,
    version=step1.version,
    model={"id": "claude-opus-5-5", "speed": "fast"},
)
```

Fast mode is requested through `speed`, requires a model that supports it on Claude Managed Agents, and comes with premium pricing. Because the `id` moved from `claude-opus-5-6` to `claude-opus-5-5` and `effort` was left out, the level now resets to the default of `claude-opus-5-5`.

| After | Effort | Geo pin |
| --- | --- | --- |
| Create | `high` | `us` |
| Update 1 | `high` | none |
| Update 2 | default of `claude-opus-5-5` | none |

Amazon Bedrock differs in some aspects of agent configuration.